The sample `pdf-processing/` layout shows how an Agent Skill on Claude Platform can be organized as a directory. `SKILL.md` holds the main instructions, `FORMS.md` is a form-filling guide, and `REFERENCE.md` is a detailed API reference. A utility script lives in a subfolder at `scripts/fill_form.py`.

```
pdf-processing/
  SKILL.md
  FORMS.md
  REFERENCE.md
  scripts/
    fill_form.py
```